# Decision guide: `inferenceModels`, `defaultModel`, or `deniedModels`

Three keys shape the model picker of Claude Desktop on third-party (3P). Choose by what you want to fix and what you want the provider's list to decide.

**You want a fixed set of models.** Set `inferenceModels`. Its first entry is the default model, and `defaultModel` is ignored alongside it.

**You want everything that model discovery finds, with your own starting model.** Leave `inferenceModels` unset and set `defaultModel` to an ID, for example `{"defaultModel": "claude-sonnet-5"}`. This needs version 20.24353.0 or later. Besides the case above, the app ignores the key when the provider doesn't offer the model, when you turned the model off, and when the value is a family name such as `sonnet` or a display name such as `Opus 5.5` that is no model's exact ID. Editing the value later can override users' earlier model choices once.

**You want everything except certain models.** Use `deniedModels`, available from version 20.10192.0. The setting `{"deniedModels": ["opus"]}` turns off all Opus models, and the others stay available, including those that the provider adds later.

For `defaultModel` and `deniedModels` alike, update devices before you deploy the key, since earlier versions don't recognize it.

**You want the setting to reach other surfaces.** Check this table first:

| Surface | `defaultModel` | `deniedModels` |
|---|---|---|
| Claude add-in for Microsoft 365 | Doesn't apply | Not covered |
| Claude Code in a terminal | Doesn't apply | Not covered |

`deniedModels` also leaves out subagents on an SSH host where a launcher starts Claude Code.